**Sorry if this is basic: our claude.ai project got upgraded yesterday and I only have the old ID. How do I find the new one for tagging?**

You can't derive it from the old one, because no field links a classic project's ID to its upgraded project's ID. The quickest route is the upgraded project's claude.ai URL: copy the part after `/project/` and before any question mark.

You can also get it from the spend CSV export under Organization settings in claude.ai, the Claude Enterprise Analytics API, or List projects in the Compliance API. For the last one, keep `read:compliance_user_data` off the key that sets tags, since that scope can read every chat, file, and project in your organization. The project tag endpoints are in beta.